"What do I call first, and what do I call last?" Tomás, a contractor adding session capture to a Windows interview-practice tool, wants the order straight before he writes any C++.

The Zoom plugin's Windows cloud recording example, in Anthropic's knowledge-work-plugins repository, lays out the Zoom Video SDK flow in four steps. First, check `canStartRecording()`. Second, start recording with `startCloudRecording()`. Third, handle consent in the `onCloudRecordingStatus()` callback, which the SDK invokes on the app's delegate with a status and a consent handler. Fourth, stop with `stopCloudRecording()`.

The first, second and fourth steps are calls Tomás makes on the recording helper object. The third is a method he overrides in his delegate class:

```cpp
void onCloudRecordingStatus(RecordingStatus status,
                            IZoomVideoSDKRecordingConsentHandler* handler) override {
    m_recordingManager->OnRecordingStatus(status, handler);
}
```

Here `m_recordingManager` is the example's `RecordingManager` object, which processes the status and the consent.